**Three names for a bug tracker's labels**

A climbing-gym chain has an agent that checks equipment logs from thirty locations by farming the work out to helpers. Bug reports keep saying "the job broke" without telling whether the capability was off, the generated plan was wrong, or last night's pass failed.

Claude Managed Agents (beta) has a separate term for each, and the team can use them as labels:

- **Dynamic workflows** is the feature. It lets an agent write workflows and start runs.
- A **workflow** is the program that the agent writes. It runs many agents and combines what they return.
- A **workflow run** is the execution of one workflow.

A report that the agent can't launch such jobs at all concerns dynamic workflows. A complaint about how the logs were divided concerns the workflow. Last night's failure concerns one workflow run.